A parser that assumes advice is always readable can break even though the API never changed. In Claude Managed Agents (beta; no advisors on Amazon Bedrock), each advisor model has a policy on whether clients can read its guidance, and that policy may shift over time. Branch on the block type and cover both cases: `text` for readable advice and a placeholder otherwise. Never include that placeholder in an event you send, since the platform answers with a 400 validation error whenever a client submits a `redacted` block.